**Should I script Claude's reasoning step by step?**

*I've written a twelve-step procedure telling Claude exactly how to analyze each bug report. The results are fine but a bit mechanical. Would adding more detailed steps help?*

Try going the other way. Anthropic's prompting guidance for current models (Claude 4.6 and later, plus Claude Haiku 4.5) favors general instructions over prescriptive steps. A short prompt such as "think thoroughly" often produces better reasoning than a plan written out by hand, because Claude's own reasoning frequently goes beyond what a person would have prescribed. For your bug reports, describe the problem and ask for thorough thinking in place of the twelve steps. One exception on wording: Claude Opus 4.5 with thinking off is particularly sensitive to the word "think," so try "consider" or "evaluate" there.